A platform developer needs one provider-specific field included when Claude Code calls the model. Finding no flag or setting for it, he began sketching a small proxy that would rewrite each request.

The environment variable `CLAUDE_CODE_EXTRA_BODY` can spare him that proxy. It takes a JSON object, which Claude Code merges into the top level of model request bodies, and it is useful for passing provider-specific parameters that Claude Code doesn't expose directly. In this example, the key and value are placeholders for whatever his provider accepts:

```bash
export CLAUDE_CODE_EXTRA_BODY='{"your_provider_parameter": "value"}'
claude
```

The merge has an exception. Some requests outside the conversation, such as `/model` checks, are sent without the extra fields, so he shouldn't count on the parameter being present in those.